A scuba school generates practice exam questions with the Claude API. To keep requests short, the developer included a single sample question about buoyancy, and now too many generated questions resemble it. Instructors have dozens of better samples and a long style guide sitting unused.

Developers often include just an example or two in a prompt. With Claude prompt caching, which reuses a processed prompt prefix to cut time and cost, they can get even better performance by including 20+ diverse examples of high-quality answers. Extensive lists of instructions and procedures can go in alongside them.

The school can collect samples across equipment, navigation, dive planning and signals, and place them with the style guide at the beginning of the prompt. On the Messages API, `cache_control` goes on the last of those blocks, and the requested topic follows. That material must stay identical between calls to produce cache hits.